business-health-check is one of the skills in the "[Retiring] Intuit QuickBooks" plugin on the Claude marketplace. It synthesizes a QuickBooks business health briefing by drawing on multiple Intuit QuickBooks app reports. Its description says to use it when the user asks broad questions, for example "how's my business doing?" or "give me the big picture". The connector it comes with stops working in January 2027.